**Which header is required: `anthropic-version` or `anthropic-beta`?**

*I've always treated `anthropic-version` as the mandatory one and beta headers as extras. Same story when reading a group's Claude Code managed settings?*

On this endpoint it runs the other way. For the Claude API's Get RBAC Group Claude Code Managed Settings endpoint (`GET /v1/organizations/claude_code/managed_settings/rbac_groups/{rbac_group_id}`), `anthropic-version` is an optional string. The `anthropic-beta` header is the one you cannot drop: it has to carry `ce-claude-code-managed-settings-2026-10-06`, and a request lacking it returns `404`. A request that sends both might use:

```bash
-H 'anthropic-version: 2026-10-21' \
-H 'anthropic-beta: ce-claude-code-managed-settings-2026-10-06'
```

The endpoint belongs to the Claude Code Managed Settings API, which is in beta and available only to Claude Enterprise organizations.